Keeping all the coding in one agent's hands while it still gets design advice takes three settings in Claude Managed Agents (beta; not on Amazon Bedrock). Delegation to inline agents and workflow runs are on by default, so both must be turned off explicitly, as in this Python SDK call:

```python
agent = client.beta.agents.create(
    name="Backend engineer",
    model="claude-sonnet-5",
    system="You implement backend features end to end. Consult the advisor before major backend design decisions.",
    multiagent={
        "type": "multiagent_20261001",
        "advisor": {"type": "enabled", "model": "claude-opus-5-6"},
        "subagents": {"type": "disabled"},
        "workflows": {"type": "disabled"},
    },
)
```

Drop the `subagents` and `workflows` lines and `client.beta.agents.create` returns an agent that can delegate and launch runs too.